Streamlines that track the expected differentiation, latent time (pseudotime from velocity) that correlates with known biology, and gene phase portraits with clear dynamics are the three things to look for when interpreting an RNA velocity result from veloVI, a deep learning velocity method. Anthropic's bio-research plugin lists them in the veloVI reference of its scvi-tools skill, which names this combination a good velocity signal.